**Did Adam Ward's Claude Code sales digest really send out a made-up link at one point? How did the team handle it?**

It did, by Ward's own account. In an early run of the weekly digest for Anthropic sales reps, an event had no URL in the events sheet, and Claude composed a plausible-looking address that led nowhere. The team immediately wrote a hard rule into the prompt: never invent a URL. Under that rule, a link renders only if the address comes character for character from the sheet. A later version went further and dropped linkless events from the briefing entirely, because the team concluded that events sellers can't register anyone for are just noise.